**The deployment directory of an added MCP tunnel host**

The deployment directory holds `config/`, `.env` and `data` on a Docker Compose host added to a Claude Enterprise MCP tunnel. Fill the four `.env` variables with values from the first host's file. If a tunnel stack already runs on this host from a directory named `mcp-tunnel`, choose another install name, since reusing it replaces that stack's containers and can overwrite its files.

```bash
mkdir -p mcp-tunnel/config && cd mcp-tunnel
cat > .env <<'EOF'
TUNNEL_ID=tnl_01...
TUNNEL_DOMAIN=abc123.tunnel.anthropic.com
PROXY_IMAGE=us-docker.pkg.dev/anthropic-public-registry/images/tunnel-gateway@<gateway-digest>
TUNNEL_CLIENT_IMAGE=us-docker.pkg.dev/anthropic-public-registry/images/tunnel-client@<client-digest>
EOF
sudo install -d -m 0700 -o 65532 -g 65532 data
```